**`stream.lockShare` (Zoom Video SDK for Web)**

`lockShare` is a host-only method on the media stream of the Zoom Video SDK for Web, the `stream` object returned by `client.getMediaStream()`. It takes a boolean and locks or unlocks screen sharing. Passing `true` leaves the host as the only one who can share, and passing `false` lets anyone share. The method appears under share privilege management in the screen-share guide of the partner-built Zoom plugin in anthropics/knowledge-work-plugins.

```javascript
await stream.lockShare(true);  // Only host can share
await stream.lockShare(false); // Anyone can share
```